**System prompt for a cheap research subagent in Managed Agents: what goes in it?**

Keep it narrow. A research worker in a Claude Managed Agents (beta) multiagent session needs three instructions: stick to the question it was handed, search and read as much as that takes, and report briefly with evidence. In the Python SDK, this is the `system` argument of the worker's `client.beta.agents.create(...)` call:

```python
system="Answer exactly the question you are given. Search and read as much as you need, then report concise findings with a source URL or file path for every claim.",
```

Only the worker's report returns to the coordinator, the agent that delegated the task, so concise findings keep the coordinator's context small. Every claim in that report carries either a source URL or a file path.